**Briefing: Who Uses the Commercial Counsel Plugin, and What Tracks Existing Contracts**

Anthropic's claude-for-legal repository offers the Commercial Counsel plugin to four groups, each with its own primary workflows.

- **Commercial counsel** handle vendor agreement review, escalation routing and stakeholder summaries.
- **Contracts managers and paralegals** handle NDA triage, renewal tracking and first-pass review.
- **Procurement** gets renewal awareness and receives stakeholder summaries.
- **Sales and BD** (business development) can self-serve NDA triage before pinging legal.

The plugin's tools come in two kinds. Interactive commands run only when someone invokes them while working a matter. Three scheduled agents, named renewal-watcher, deal-debrief and playbook-monitor, watch what moves while the user is not looking.

For renewals, the relevant agent is renewal-watcher. Its default cadence is weekly, on Monday. It watches the renewal register, the plugin's record of cancel-by deadlines, and posts what is coming up in the next 90 days. Cancel-by windows that fall in 0–13 days receive red-flag escalation.

For a contract whose terms have changed since signing, the relevant tool is an interactive command backed by the amendment-history skill:

```
/commercial-legal:amendment-history [file(s)]
```

The skill offers two kinds of result. One is a summary of the changes across a base agreement and all of its amendments. The other follows a specific provision through to its current controlling language.